**Q: People keep mentioning "prompts" as an MCP server feature. What does that mean in practice, and what does a user see?**

In the Model Context Protocol (MCP), a prompt is a parameterized message template that a server provides. The host application surfaces it as a slash command or a menu item. The user picks it and fills in the arguments, and the resulting messages land in the conversation.

A `summarize` prompt, for example, can take `text` and `max_words` and produce a message asking for a summary of that length. Prompts are user-controlled: the person triggers them, unlike tools, which Claude decides when to call. The `build-mcp-server` skill in the `mcp-server-dev` plugin (anthropics/claude-plugins-official) describes them this way.